**Child organization Analytics API keys: two jobs**

Each child organization's Analytics API key handles two tasks that a parent organization's key can't, even though the parent key reports usage and cost across its child organizations. The first is grouping or filtering by project tag or by chat and session tag; the parent key gets a `400` error because every organization has its own tags. The second is getting project names, since the parent key can't call Get Chat Project Usage or Get Project Usage. Both rules belong to Claude Platform's Usage and Cost Analytics API (beta, header `analytics-usage-cost-2026-08-24`).